**Code review: a headless Claude Code job, checked against version 2.1.277**

A headless job runs Claude Code non-interactively with `claude -p`. This script was submitted for review:

```bash
export TASK_MAX_OUTPUT_LENGTH="$OUTPUT_LIMIT"
rm -rf "$BUILD_DIR/cache"
claude -p "Run the tests in the background and summarize failures"
```

**Line 1: delete it.** Claude Code 2.1.277 (September 18, 2026) removed the deprecated TaskOutput tool. `TASK_MAX_OUTPUT_LENGTH` and the `taskOutputMaxChars` setting stopped having any effect, and Claude reads a background task's output file with the Read tool instead.

**Line 2: guard the variable.** An empty `BUILD_DIR` turns the target into `/cache`. The shell form `${VAR:?}` stops the command when the variable is unset or empty:

```bash
rm -rf "${BUILD_DIR:?}/cache"
```

Claude Code recommends the same pattern for commands that Claude runs. In 2.1.277 the dangerous-rm permission prompt began naming the flagged `rm` command and suggesting a `${VAR:?}` guard, so that headless runs can recover.

**Line 3: no change needed.** The release dropped the background Haiku auto-title request from `claude -p` runs launched outside an SDK or IDE. Start-up for SDK and `-p` use also improved, because the first turn no longer waits on the per-directory CLAUDE.md lookup.

**On the planned `/ultrareview` step.** Check the repository first. As of 2.1.277, `/ultrareview` in a non-interactive session refuses when the repository has no base branch or shared history. When there is nothing to review, its message states which case applies and offers a command that reviews the latest commit. A new repository's first commit is reviewed in full.